A customer could sign up for a service with a Claude account and later find that the same login no longer works. This can happen to some people in Claude Enterprise organizations, and an earlier sign-up through Claude doesn't exempt them. Giving every account another way to log in is part of building signing in with Claude, the beta login feature on Claude Platform.